**Claude Code on Claude Models on Google Cloud (Anthropic managed)**

Claude Code can be used with your Google Cloud project through Claude Models on Google Cloud (Anthropic managed). That offering is the Claude API, run by Anthropic, with access and billing handled by Google Cloud. Claude Code is one of its four feature areas, next to Messages API features, Claude Managed Agents, and administration and compliance. Setup steps and feature availability are covered in the guide "Claude Code with Claude Models on Google Cloud (Anthropic managed)" on code.claude.com.